Who looks at flagged conversations once a workspace is reconfigured? The security lead at a warehouse-robotics vendor asks this before the company changes the workspace behind its customer-facing fleet assistant. Her colleagues also share Claude Code data with Anthropic, and she assumes that arrangement is unrelated.

The planned change is turning on Enterprise Frontier Safeguards (EFS), which the company will offer to its customers on Claude Platform. Switching EFS on, whether the workspace is new or already exists, turns off Anthropic Human Review, the review that an Anthropic team performs on what safety monitoring finds.

Her assumption fails if the data sharing runs in the same organization. Turning off Human Review ends Claude Code data sharing in the Development Partner Program, and the effect reaches the whole organization. Anthropic requires customer traffic in one organization and internal use of Claude in another; separate workspaces in one organization aren't enough.